Forty years of a sailing club's newsletters add up to roughly 350,000 tokens, and a volunteer wants to put them all in one prompt to build a club timeline. The club's existing Microsoft Foundry deployment runs Claude Haiku 4.5.

That model is too small for the job. On Foundry, exactly two models have a 200k-token context window: Claude Haiku 4.5 (`claude-haiku-4-5`) and the deprecated Claude Opus 4.5 (`claude-opus-4-5`). All other available models there have a 1M-token context window.

The volunteer can deploy any of those others. Claude Haiku 5.5 (`claude-haiku-5-5`) stays in the same family, has the 1M-token window, and is offered both hosted on Azure and hosted on Anthropic. After creating the deployment, send its name in the `model` parameter; by default the name is the model ID.